**Q: I set up the generic `to_json` tool for Claude on Bedrock. Can my prompt just say "extract the important stuff" and leave it there?**

No, be very explicit about the structure you want. The `to_json` tool, as taught in the Claude Academy course "Claude with Amazon Bedrock", has a schema that accepts any object. Your exact requirements are therefore specified in the prompt, which does the job that a detailed schema would otherwise do.

Tell Claude to call `to_json`, then write out each field. The course's article example ends its prompt this way:

```
When you call to_json, pass in the following structure:
{{
    "title": str # title of the article,
    "author": str # author of the article,
    "topics": List[str] # List of topics mentioned in the article
}}
```